**Q: Quick check on swift-lsp for Claude Code: `.swift` is the file type it's meant for, right?**

Correct. The swift-lsp plugin lists one supported extension, `.swift`. The plugin is in Anthropic's `anthropics/claude-plugins-official` repository, and its job is to provide SourceKit-LSP, the Swift language server, to Claude Code so that Claude Code has code intelligence for Swift projects. Files ending in `.swift` are therefore the ones the plugin supports, and no other extension appears in its list of supported extensions.